The `has_more` flag drives the pagination loop of the Claude Code Analytics API, which requires Admin API credentials. The procedure has three steps:

1. Make the initial request, adding `limit` if a particular page size is wanted.
2. When `has_more` is `true`, send another request whose `page` parameter holds the `next_page` value just returned.
3. Keep going until a response has `has_more` set to `false`.

A follow-up request from step 2 looks like this:

```bash
curl "https://api.anthropic.com/v1/organizations/usage_report/claude_code?\
starting_at=2025-09-08&\
page=page_MjAyNS0wNS0xNFQwMDowMDowMFo=" \
  -H "anthropic-version: 2026-10-21" \
  -H "x-api-key: $ANTHROPIC_ADMIN_KEY"
```